Anyone expecting a bare line of reply text from a terminal request to the Claude Messages API will see more than that. The text sits in a `content` block marked `"type": "text"`. Around it are `model`, an `id` such as `msg_01YMmR5XodC5nTqMxLZMKaq6`, `"type": "message"`, `"role": "assistant"`, a `stop_reason` such as `end_turn`, and `usage` with `input_tokens` and `output_tokens`. This complete API object is the response of the `ant` CLI command `ant messages create`.